**Zoom REST API regional URLs**

The Zoom REST API has a global default URL, eight regional URLs and a vanity-account pattern, as listed in the Zoom Plugin's API Architecture reference. Each base URL is the API URL plus `/v2`.

| Region | API URL |
|---|---|
| Global (default) | `https://api.zoom.us` |
| Australia | `https://api-au.zoom.us` |
| Canada | `https://api-ca.zoom.us` |
| European Union | `https://api-eu.zoom.us` |
| India | `https://api-in.zoom.us` |
| Saudi Arabia | `https://api-sa.zoom.us` |
| Singapore | `https://api-sg.zoom.us` |
| United Kingdom | `https://api-uk.zoom.us` |
| United States | `https://api-us.zoom.us` |
| Vanity account | `https://{vanity}.zoom.us` |